**Q: How do I get a Claude Managed Agents session to keep revising a report until it meets my bar, without me nudging it each round?**

Start it with an outcome. When a job produces one deliverable, such as a report, a dataset or a pull request, the default kickoff (the event that starts the work) is `user.define_outcome` with a rubric attached. The rubric lists explicit criteria that can each be graded independently. "A good report" can't be graded, whereas "a CSV with a numeric `price` column per SKU" can. The harness, meaning the hosted machinery that runs the agent, iterates on the work and grades it until the rubric passes.

Pick one kickoff per session. If `user.define_outcome` starts the session, don't add a `user.message` kickoff as well.